**`final_response` in the customer service agent recipe**

`final_response` holds Claude's closing text reply in the Claude Cookbook customer service agent recipe (April 3, 2024, Python, Claude API). It is computed after the tool loop, the part of the code that runs requested tools, has finished. The expression takes the text of the first content block that has a `text` attribute, and it yields `None` when the response contains no text block.

```python
final_response = next(
    (block.text for block in response.content if hasattr(block, "text")),
    None,
)
```